A `claude plugin eval` suite in Claude Code makes roughly cases × runs agent runs with the plugin loaded, and the same number again for the no-plugin baseline, which repeats the runs without the plugin. At the default of three runs, one case comes to six runs. In addition, every `llm` or `baseline` grader triggers three short judge calls per run. All of these are real model calls on your account.